**Putting trigger phrases in a skill description**

A skill author who wants Claude to recognize when a skill applies can write the user's likely wording into the description field of the SKILL.md frontmatter. For a project management skill, that wording could be "sprint", "Linear tasks", "project planning" or a request to "create tickets". Those four phrases come from the sample description for managing Linear project workflows (sprint planning, task creation, status tracking) that Anthropic offers in "The Complete Guide to Building Skills for Claude" as a good description because it includes trigger phrases.